Beatriz works on a library's reference assistant built with Claude Managed Agents. She is handling search results and has two questions: how to tell whether citations are switched on for a given result, and what shape the result's text takes.

The beta Managed Agents API defines a type for each. `BetaManagedAgentsSearchResultCitations` holds the citation settings for a search result, with one boolean field, `enabled`, saying whether citations are enabled for that result:

```json
{ "enabled": true }
```

`BetaManagedAgentsSearchResultContent` holds text content within a search result. It has `type: "text"` and a `text` string with a minimum length of 1:

```json
{ "type": "text", "text": "Opening hours are listed on the main page." }
```

An empty string breaks the minimum length, so Beatriz's validation treats content with empty `text` as invalid.